Yuki, an identity administrator, manages entries at /v1/organizations/federation_issuers on the Claude API with a folder of saved HTTP requests. She is rewriting them in Go, and `client.Organization.Issuers` does not compile.

The Anthropic Go SDK (anthropic-sdk-go) nests federation issuers under `client.Organization.Federation.Issuers`. `New` sends POST /v1/organizations/federation_issuers, and `List` sends GET to that path. For one issuer, `Get` (GET) and `Update` (POST) use /v1/organizations/federation_issuers/{federation_issuer_id}.

```go
// newBody:    anthropic.OrganizationFederationIssuerNewParams
// query:      anthropic.OrganizationFederationIssuerListParams
// updateBody: anthropic.OrganizationFederationIssuerUpdateParams
created, err := client.Organization.Federation.Issuers.New(ctx, newBody)
page, err := client.Organization.Federation.Issuers.List(ctx, query)
issuer, err := client.Organization.Federation.Issuers.Get(ctx, federationIssuerID)
updated, err := client.Organization.Federation.Issuers.Update(ctx, federationIssuerID, updateBody)
```

`New`, `Get` and `Update` all return a `*anthropic.FederationIssuer`, and `List` returns a `*pagination.PageCursor[anthropic.FederationIssuer]`. Of the four calls, `Get` is the one with no params struct; it takes just the context and the issuer's ID.